**Blocking or prompting for a single managed MCP tool**

To deny one MCP tool in Claude Desktop on 3P Code sessions, an administrator gives it the `toolPolicy` value `blocked`, which yields a `permissions.deny` rule on its `mcp__<server>__<tool>` name; `ask` yields a `permissions.ask` rule. Marking a tool `allow` grants no pre-approval in local sessions or those on an SSH host. These values sit on the servers in `managedMcpServers`, which also sets `strictPluginOnlyCustomization` to `["mcp"]` whenever some entry is not `policy-only`. The resulting managed policy can be replaced by a separate Claude Code policy.